# Design note: per-developer budgets in a proxy behind the Claude apps gateway

**Goal.** Our proxy should attribute spend to individual developers and enforce a per-user budget on traffic from the Claude apps gateway.

**Mechanism.** We point the `base_url` of a `provider: anthropic` upstream at the proxy instead of the Anthropic API and set `forward_user_identity: true` on it. The setting is `false` unless changed and needs a gateway running Claude Code v2.1.233 or later.

**Identity signals.** The gateway adds `x-claude-gateway-user-id`, holding the identity provider (IdP) subject from the token's `sub` claim. It also adds `x-litellm-end-user-id` and `x-claude-gateway-user-email`, each holding the developer's email when the IdP supplied one. A token with no email yields the user ID header alone, so the proxy must handle requests without either email header.

**Rejected option.** Grouping on `x-claude-code-session-id` can't work. The gateway forwards none of Claude Code's `x-claude-code-*` headers to any upstream, so grouping by developer relies on the three headers above.

**Enforcement.** Failover means the gateway retries a request on the next upstream in its list. When the proxy answers `429` to a request that carried the developer's email, the gateway skips failover and returns that response unchanged, so the budget holds. All other proxy responses follow the ordinary failover rules.

**Risks.** A `429` to a request lacking email headers is treated as upstream capacity and fails over, which bypasses the budget. If our IdP puts the email in a different claim, we set `oidc.email_claim` to it. The gateway server must also be at v2.1.267 or later, because earlier versions failed over on every `429`.